**Q: First time filling in an MCP SEP file. What goes in the `Sponsor` line, my name or the working group's?**

A: It names a person along with the group they represent. In a Model Context Protocol Specification Enhancement Proposal (SEP), the `Sponsor` header identifies the Maintainer or Core Maintainer who acts on behalf of the sponsoring group. The value takes forms like these:

```
Name (@handle), on behalf of the Transports Working Group
Name (@handle), on behalf of the Core Maintainers
```

If a working group sponsors the SEP, a qualified WG Lead (working group lead) may fill the role. If the Core Maintainers sponsor it, the Core Maintainer they designated fills it. The header names this person once a group has agreed to sponsor the SEP.